**Getting a token for the Claude API's federation endpoints**

Calling the Claude API's beta federation issuer or federation rule endpoints takes an OAuth access token that has the `org:admin` scope, since an Admin API key is not accepted there. Such a token can come from a workload identity federation rule, where workload identity federation is abbreviated WIF. It can also be obtained by logging in with the `ant` command and requesting the scope:

```
ant auth login --scope org:admin
```